**Terminal and saved report disagree on error wording**

During a replay of captured conversations against the first-party Claude API, the screen displays complete error messages while the saved file holds less. This is deliberate. Validation messages may repeat values from the request, so most errors are kept as just a type plus a field path. The exception is a 400 from the preserved-thinking conversation check, seen on models like Claude Haiku 5.5, which is recorded as a reconstruction (block path, fixed clause, first-changed-message diagnostic) in place of the server's wording. This behavior belongs to `drop_block_probe.py --json`.